**Q: Our support bot runs on Claude Sonnet 4.6 and moves from a triage phase to a billing phase. Does upgrading to Claude Sonnet 5.6 help with changing its setup between phases?**

It does. Partway through a conversation, Claude Sonnet 5.6 lets you add system messages, so billing instructions can arrive when that phase begins. You can also change tools partway through, although that ability is in beta.

Both are new when migrating from Claude Sonnet 5, Claude Sonnet 4.6, Claude Sonnet 4.5, Claude Sonnet 4 or Claude Haiku 4.5. To retire a triage tool, use a `tool_removal` block (beta). Simply dropping it from the request counts as an edit to earlier turns, and Claude Sonnet 5.6 might keep calling it.